Grace wrote an endpoint that receives Zoom's meeting notifications, and it opens WebSocket connections before replying. She wonders whether that slow reply is a problem and where the security check belongs.

The order of steps is spelled out in the webhook handler of the Zoom plugin's RTMS (Real-Time Media Streams) bot example, part of a partner-built Claude plugin. The Express route on `/webhook` first verifies the signature using the `x-zm-signature` and `x-zm-request-timestamp` headers and returns 403 if it is invalid. It then responds 200 at once, because Zoom expects a 200 within 3 seconds. Only afterwards does it process the event asynchronously.

```javascript
app.post('/webhook', express.json(), async (req, res) => {
    const signature = req.headers['x-zm-signature'];
    const timestamp = req.headers['x-zm-request-timestamp'];

    if (!verifyWebhookSignature(req.body, signature, timestamp)) {
        return res.status(403).send('Invalid signature');
    }

    res.status(200).send();

    const event = req.body;
    // process the event here
});
```